**Spending remaining API credits after leaving Max, Ultra, or Team**

A Claude subscriber who cancels a Max, Ultra, or Team plan, or who gets a refund for one, can keep spending the included credits already in hand up to their expiry, but receives no new ones. The credits in question are the monthly API credits that come with those three plans. Each batch lasts until its billing cycle ends.